A student writing his first Zoom chat bot wants to know what his server receives when someone types a command followed by a city name. He is unsure whether he gets the command word or only the text after it. The Zoom plugin's Team Chat webhook guide, part of a partner-built Claude plugin, walks through an illustrative weather bot:

```
1. User types "/weather San Francisco" in Zoom Team Chat
2. Zoom sends POST request to your Bot Endpoint URL
3. Your server receives webhook with payload.cmd = "San Francisco"
4. Your server calls weather API
5. Your server sends chatbot message back with weather data
```

The Bot Endpoint URL is the address where Zoom delivers webhooks. The `cmd` field in the payload holds the text after the slash command, so the student's code gets "San Francisco" without "/weather". Calling the weather API and sending the chatbot message back are jobs for his own server.